The SpendLimit object in the Claude Enterprise Admin API (public beta, Enterprise plans with usage credits enabled) is a cap on usage credit spending configured at one scope level. Its `type` is always `"spend_limit"` and its `id` starts with `spl_`. The RFC 3339 timestamps `created_at` and `updated_at` record when it was first set and last changed. `amount` is a string in minor units, or `null` for unlimited, `currency` is the organization's ISO 4217 billing currency, and `period` is the recurring enforcement window.

```json
{
  "type": "spend_limit",
  "id": "spl_01AbCdEfGhIjKlMnOpQrSt",
  "created_at": "2026-05-01T12:00:00Z",
  "updated_at": "2026-05-03T09:14:11Z",
  "scope": { "type": "user", "user_id": "user_01AbCdEfGh" },
  "amount": "50000",
  "currency": "USD",
  "period": "monthly"
}
```